Cache diagnostics on Claude Platform is opt-in: an application enables it by sending the `diagnostics` object in its request, and no beta header is involved. The first-party Claude API has it at general availability. It is unsupported on Amazon Bedrock and on Google Cloud Vertex AI. Claude Platform on AWS and Microsoft Foundry are unconfirmed, since the feature's docs page lists neither, so run a test on either one before depending on it.